The IB/M&A reference of S&P Global's tear-sheet skill, published in the GitHub repository anthropics/financial-services, states that ownership structure directly affects deal complexity. It names three cases: a widely held public company, a founder-controlled company and a PE-backed company, meaning one backed by private equity. Each of these, the reference says, requires a fundamentally different deal approach. The claim appears in its instructions for the tear sheet's Ownership Snapshot.